A vice president reviewing a draft notices that a slide looks crooked, though she cannot say why. It has three boxes stacked in a column and two more placed side by side. The alignment principles in `formatting-standards.md`, part of the Pitch Agent's pitch-deck skill in Anthropic's anthropics/financial-services repository, give her two checklists. Vertically stacked boxes should share a consistent left margin position, bullet indentation, text start position and box width. Horizontally adjacent boxes should share a consistent top position, internal padding and height, with height matched where the content allows. She checks the column of three against the first list and the pair against the second. Like the rest of the file, these are best practices meant to be adapted to the template in use.